Uploads and archive downloads that suddenly fail with 400, while lists still load, can point to an encryption key problem in a Claude Enterprise organization that uses a customer-managed encryption key. The Plugins API needs that key for a version's files, and it flags an unavailable key in `error.details.error_code`. Handle both possible values, which are `cmek_key_network_blocked` and `cmek_key_disabled`.